A home-gardening advice bot sorts declined Claude API requests by type and picks a matching message for each. One day the lookup fails because the type is missing. The developer, suspecting a glitch, adds a loop that resends the request in the hope that the missing details get filled in.

The loop can be deleted. A refusal normally describes itself through `category` and `explanation`, but some refusals map to no named category. In that case both fields are `null`, and a retry does not change them.

Reliable detection comes from `stop_reason`. The bot should branch on whether it equals `refusal`, treat the two descriptive fields as possibly `null`, and keep its own wording ready for the user, for example "I can't help with that one. Could you ask it differently?"